**agent.tool_use events and memory activity**

`agent.tool_use` events in a Claude Managed Agents (beta) session stream report the tools an agent calls. The event's `name` gives the tool, and its `input` may hold a `file_path` or a `command`. Memory stores are mounted under `/mnt/memory/`, so finding that string in either field reveals the agent checking or updating its memory. This Python loop reads a `stream` opened with `client.beta.sessions.events.stream(session_id)`:

```python
for event in stream:
    if event.type == "agent.tool_use":
        inp = event.input or {}
        target = inp.get("file_path") or inp.get("command", "")
        if "/mnt/memory/" in str(target):
            print(f" [memory] {event.name}: {target}")
    elif event.type in ("session.status_idle", "session.status_terminated"):
        break
```